**Q: Writing a `UserPromptSubmit` hook in Python for the Claude Agent SDK. Arguments? Return value?**

The callback is an async function taking `input_data`, `tool_use_id` and `context`. It runs before the prompt reaches Claude, and the prompt text is in `input_data["prompt"]`. Return `{}` to let the prompt through, or a dict with `"decision": "block"` and a `"reason"` to stop it:

```python
import re

async def has_dollar_amount_hook(input_data, tool_use_id, context):
    if re.search(r"\$\d+", input_data["prompt"]):
        return {}
    return {"decision": "block", "reason": "I need a dollar amount to process this."}
```

All hook types share this signature, which is why `tool_use_id` appears even though it is `None` for `UserPromptSubmit`. As of March 9, 2026, the block reason did not surface in `ResultMessage.result`, which came back as an empty string.